**Compaction and refusals on the Claude API**

Compaction on the Claude API involves a call that writes a summary, and safeguards apply to that call. When they decline it, `stop_reason` is `refusal`, there is no summary, and no fallback runs. The application should keep the original messages. With threshold compaction, the response has a `compaction` block whose `content` is `null`. Abridged:

```json
{
  "content": [{"type": "compaction", "content": null}],
  "stop_reason": "refusal"
}
```